**Can a skill be defined in code?**

A developer who has defined subagents through the `agents` option of the Claude Agent SDK might look for a similar way to declare a skill. There isn't one. Registering skills programmatically is not something the SDK supports, so the only route is to write the skill to disk as a file. That file is `SKILL.md`, the format for Agent Skills, kept in its own directory.